**One plugin for a small support team's whole day**

Mariam leads a four-person help desk at a scheduling software company. Her team sorts new tickets, digs for answers, writes replies, passes bugs to engineers and documents fixes, and she wants Claude's help with all of it. Three teammates use a desktop app, while one prefers working in Claude Code.

The Customer Support plugin in Anthropic's knowledge-work-plugins GitHub repository covers those jobs. It provides ticket triage, escalation management, response drafting, customer research and knowledge base authoring for support teams. Anthropic designed it primarily for Cowork, its agentic desktop application, so Cowork is the natural home for most of Mariam's team. The plugin also works in Claude Code, which means the fourth teammate can use the same plugin there.